**Handling rate limits from an MCP server in Inspector scripts**

A script that hits an MCP server's rate limit through the MCP Inspector CLI can read the server's wait hint from the one-line JSON envelope on stderr. If the HTTP 429 response included a `Retry-After` header that parses, its original value appears in `retryAfter`, alongside `retryAfterMs`. The envelope also includes `method`. This failure is identified by the code `rate_limited` and by exit code `11`.